**Q: I've never touched this API before. Roughly how big is the Zoom Auto Dialer API, and how is it organized?**

As inventoried in the Zoom plugin, a partner-built Claude plugin in the anthropics/knowledge-work-plugins repository, the Zoom Auto Dialer API has 14 endpoint operations across 8 path templates. An operation is one HTTP method on one path, so a single path template can carry several operations.

The operations are grouped under 3 tags:

- Call History & Reporting has 2 operations.
- Call List Management has 5 operations.
- Prospect Management has 7 operations.

Prospect Management therefore accounts for half of the total. The inventory is in the plugin's `references/auto-dialer.md` file, inside the rest-api skill, and mirrors the official Zoom API Hub OpenAPI document.